A developer on a sales-email product is sketching logic that would decide, call by call, whether a Claude request's safety data goes to the company's own storage. The sketch also has a to-do for encrypting that data with a key the company controls.

Enterprise Frontier Safeguards (EFS) works at the workspace level. Offering it to customers is in beta on Claude Platform, and it sends safety data to a bucket held by the vendor or the customer. Once a workspace has EFS on, it applies to every request in that workspace. The developer's decision is therefore which workspace a request goes to. Customers who aren't eligible for EFS are served through a separate workspace with EFS off.

For the encryption to-do, a customer-managed key encrypts the workspace's data. That key is optional.